**Q: I ran `ssh -V` in PowerShell to sort out a jump host error in Claude Desktop, and the version is older than 9.4. How do I get it up to date?**

Claude Desktop on Windows needs that output to show `OpenSSH_for_Windows_` and 9.4 or later to connect through Microsoft's OpenSSH client. You have two routes:

* Add the **OpenSSH Client** optional feature in Windows and install pending Windows updates.
* Install Microsoft's newer OpenSSH build.

After either one, quit and reopen Desktop. Also make sure Desktop was installed with the Desktop page's download buttons, not from the Microsoft Store.

Should the same `ProxyJump`, Kerberos, or host key message come back, and someone else manages your Windows computer, send that person Claude Desktop's logs.